Enterprise Frontier Safeguards, abbreviated EFS, is an Anthropic offering that is currently in beta. A customer gets access to it under the agreement that the customer has with Anthropic. Examples of such an agreement are the Internal use only terms, the Commercial Terms of Service, and the Service Specific Terms. Customer-owned storage, which places data in a bucket in the customer's own cloud account, is part of this beta offering.